**Q: I'm new to configuring @Claude. What exactly is an "agent" in this setup?**

In @Claude's configuration model, an agent is the unit of identity. @Claude is the assistant that responds when you tag `@Claude` in a connected chat surface, and the `config-guide` skill of the claude-tag-troubleshoot plugin (in Anthropic's GitHub repository anthropics/claude-tag-plugins) gives the definition. An agent does two jobs. It owns sessions, and it carries configuration. That configuration has six parts: the model, skills, plugins, default GitHub repos, the default environment and custom instructions. So when you ask which model @Claude uses or which repos it works with by default, you are asking about settings that an agent carries.